**Q: Our platform team prefers federated identity. When did the Anthropic PHP SDK get that, and can the token exchange be aimed at one workspace?**

Workload Identity Federation was added to the client in version 0.18.0 of the Anthropic PHP SDK, released on 2026-05-04. That release brought two related authentication features, interactive OAuth and auth profiles. It also added MCP (Model Context Protocol) tool helpers and support for setting headers through environment variables.

Workspace targeting followed one day later. Version 0.19.0 (2026-05-05) allowed the client to target a workspace for OIDC federation token exchange, so that part of your setup needs 0.19.0 or later, while federation itself dates from 0.18.0.